`server_timeout`, a beta `stop_reason` in the Claude Messages API, means that the API ended the request at or before its server timeout. It concerns requests that have Resumable Messages enabled, the beta feature that lets one turn span several requests. The response counts as truncated. To see whether the turn can go on, look at `stop_details.resumption`: if its type is `available`, resume the turn.